A contracts specialist at a media company has an employment agreement with a problem in its ownership terms. An earlier memo ended by telling him to send the matter to the lawyers, which left him guessing whose desk it belonged on.

Anthropic's claude-for-legal ip-legal plugin rules out that ending in its ip-clause-review skill. One item on the skill's pre-delivery checklist reads: "Approver named per practice profile, not 'escalate to legal'." The practice profile is the CLAUDE.md file, written by the plugin's cold-start interview, from which the plugin learns a team's enforcement posture, portfolio, and approval matrix. Claude is to take the approver from that file. The memo template has a line for it near the top:

```markdown
**Approval needed from:** [name, per practice profile]
```

A closing "Approval routing" section draws on the same profile to say who approves and what triggers automatic escalation.